**Which federation objects have API endpoints?**

*Sketching a provisioning script for Claude's Workload Identity Federation. Is there a separate base path for it?*

Three kinds of Workload Identity Federation (WIF) resources can be created and managed programmatically through the Claude Admin API: service accounts, federation issuers, and federation rules. They don't have a base path of their own. Their endpoints share the `/v1/organizations` prefix with the rest of the Admin API, so the full URLs start with `https://api.anthropic.com/v1/organizations/`. Each request needs the API version header and an OAuth bearer token carrying the `org:admin` scope. In the Python SDK, with such a token configured, listing service accounts looks like this:

```python
client = anthropic.Anthropic()

service_accounts = client.organization.service_accounts.list()
```